Porting a schema from an OpenAPI description to Claude Sonnet 5.6 or Claude Opus 5.6 means rewriting every field marked `nullable`, because that keyword isn't part of JSON Schema and Claude API structured outputs return a 400 for it on these models. A plain field such as a middle name gets a type list that includes null:

```json
{"type": ["string", "null"]}
```

A field that also uses `enum`, `const` or `allOf` takes a different form, an `anyOf` that includes `{"type": "null"}`.